`validate-plugins/lib/common.sh` is the shared file of safety predicates (checks) for the plugin marketplace CI actions in the GitHub repository anthropics/claude-plugins-community. It covers a host allowlist, a metacharacter blocklist, and quoting/`--` discipline. Although the file sits inside the `validate-plugins` directory, the other two actions, `bump-plugin-shas` and `scan-plugins`, reuse it as well. All three actions are bot-free. The repository's README marks the repository as deprecated.